**Pin or follow `"latest"`? Setting `version` on a Managed Agents skill reference (TypeScript)**

A skill reference is an entry in the `skills` array passed to `agents.create()`. For a custom skill, the entry's `skill_id` is the ID from the Claude Platform Skills API. The work is split: the Skills API, under `/v1/skills`, manages the skill and its versions, while the agent definition is where the skill gets attached.

The reference's `version` field has three possible states.

- **Omitted.** The field is optional, for Anthropic skills and custom skills alike, and defaults to `"latest"`.
- **Set to `"latest"`.** This states the default explicitly.
- **Set to a specific version number.** This pins the agent to that one version of the skill.

Choose the third state when the agent should use one particular version. In this example `pinnedVersion` holds the version number you selected:

```ts
const agent = await client.beta.agents.create(
  {
    name: "Contract Summary Agent",
    model: "claude-opus-5-6",
    system: "You summarize supplier contracts.",
    skills: [
      { type: "custom", skill_id: "skill_abc123", version: pinnedVersion },
    ],
  }
);
```

To select that number, go through the skill. All four version operations (Create Version, List Versions, Get Version and Delete Version) sit beneath `/v1/skills/{id}/versions`, so each needs the parent skill's ID, the same value you put in `skill_id`. Start with `GET /v1/skills/skill_abc123/versions` to see the versions available.

Two fetch calls help confirm the reference before you create the agent. Get Skill, `GET /v1/skills/{id}`, returns the skill that `skill_id` names. Get Version, `GET /v1/skills/{id}/versions/{version}`, returns the single version that you intend to pin.